**Q: I bumped Esc halfway through filling out a long elicitation form in the MCP Inspector's terminal UI. I assume that cancelled it and my typing is gone?**

Nothing has been lost yet. In a sampling or form elicitation dialog of the MCP Inspector TUI, `Esc` does not throw the form away. It opens a one-line prompt, and your next key decides the outcome:

- For a sampling request, `r` rejects it.
- For an elicitation, `d` declines it or `c` cancels it.
- Any other key takes you back to the form with everything you typed still in place.

So after an accidental `Esc`, press a key that isn't one of those actions and keep editing. URL elicitation dialogs behave differently, because there `Esc` cancels the request.